Suppose a verified organization needs to send long text together with images and get a long written answer back. A context window of 1M tokens, with responses of up to 128K tokens on the synchronous Messages API, is what Claude Mythos 5.1 offers for that job. Images go in only one direction with this model: they are accepted as input alongside text, while the output is text.